**I'm new to this and just edited the `k12-lesson-prep` skill in my copy of anthropics/k12-teacher-skills. Someone told me I check it simply by trying it in Claude. Is that really how it's done?**

That's correct. Under the heading "Running tests," the CONTRIBUTING.md of anthropics/k12-teacher-skills says: "To test the skill or your changes, load them into Claude." The instruction applies whether you want to try out a skill as it stands or check an edit you made. In your case, you would load your modified `k12-lesson-prep` into Claude and try it there. The same method applies to the repository's other three skills, `k12-lesson-plan-creation`, `k12-lesson-differentiation` and `k12-check-for-understanding`.